**Q: A colleague told me Microsoft Foundry supports every version of Claude's web fetch tool. Our deployment is hosted on Azure. Can we use `web_fetch_20260318`?**

Not on that deployment. Your colleague is right only for Microsoft Foundry deployments hosted on Anthropic, which support all web fetch versions. Deployments hosted on Azure support only the basic version, `web_fetch_20250910`. That means no dynamic filtering (Claude filtering fetched content with code before it reaches the context window), no response inclusion, and no cache bypass. On an Azure-hosted deployment, put this entry in the request's `tools` array:

```json
{"type": "web_fetch_20250910", "name": "web_fetch"}
```

Check where a Foundry deployment is hosted before choosing a tool version.